**Q: The portal never offered me a "Customer use" option. OK to accept the EFS terms anyway and fix it afterward?**

Start by reading the **Enterprise Frontier Safeguards** (EFS) card under **Programs** in the Verification Portal. For a company offering EFS to customers on Claude Platform, that card should mention your customers. If it doesn't, you need to choose **Customer use** when the portal asks, and you need to do so before accepting the terms. When the card omits customers and the option isn't offered, don't accept: stop the setup and ask your Anthropic account team. Be sure about the choice when it does appear, because you can't switch back from **Customer use** on your own.